For a game-design course, Henrik wants four agents to play villagers who trade and argue in one shared world. His first attempt started them all from the same folder, and each agent's notes kept replacing another's.

The Claude Agent SDK's multi-agent container pattern suits this project. It runs multiple SDK subprocesses inside one container and is best for agents that must collaborate closely, such as multi-agent simulations where agents interact in a shared environment.

Two precautions apply. First, every agent needs its own working directory so that agents don't overwrite each other's files. In the Python SDK, that means a distinct `cwd` per `query()` call:

```python
options=ClaudeAgentOptions(cwd="/work/session-a")
```

Second, settings loading must be isolated so that per-agent `CLAUDE.md` memory files don't leak across agents. Otherwise the blacksmith's memory file could end up shaping the farmer.